Exit status `3` is missing from the lookup table that a drone-photography marketplace wrote for its Access Transparency checks, and it just appeared. It concerns pending events: those whose index is beyond the latest published checkpoint (signed summary) of Claude Platform's transparency log (beta). Pending is normal for a short time after an event appears, and Anthropic's `axt-verify` settles it differently per command.

`axt-verify run` records the event, verifies it on a later run once a checkpoint covers it, and fails it if that takes longer than 24 hours.

`axt-verify events FILE` has no later run, so it waits up to a minute for a covering checkpoint. If none arrives, it reports the event as not yet covered and exits with `3`. Run it again later. If the same event is still not covered on two runs at least a day apart, escalate it as a verification failure, as for exit status `1`.